MagicSchool maintains several safeguards beyond its Claude-powered moderation layer. Students on the K-12 platform see regular in-chat reminders of the AI's role and potential inaccuracy, along with prompts to take a break. Structured prompting around each tool, separate from the moderation layer, enforces boundaries and task focus. An auto-eval pipeline, meaning automated evaluation, flags issues arising from model and usage drift, and the company tests regularly against real and edge-case scenarios.